A developer at a travel-booking company is writing a parser for the team's Claude API cost export. One column refers to geography, and she isn't sure which values to expect or where they come from.

The column is `inference_geo`, a field in results from the legacy Get Cost Report endpoint, `GET /v1/organizations/cost_report`. It records the inference geo used, as `"global"`, `"us"` or `"not_available"`. The value matches the `inference_geo` parameter of the requests if they set one. Otherwise it comes from the workspace's `default_inference_geo`.

Two cases need care. For models that don't support specifying `inference_geo`, the value is `"not_available"`. When the report isn't grouped by inference geo, the field is always `null`. Her parser should therefore accept all three strings plus `null`, and keep `"not_available"` distinct from `null`. For new integrations, use `GET /v1/organizations/analytics/cost`.